Step 1 of the earnings-preview skill, in Anthropic's anthropics/financial-services repository, is called Gather Context and gives Claude four tasks. Claude identifies the company and the reporting quarter. It pulls consensus estimates through web search, covering revenue, earnings per share (EPS) and key segment metrics. It finds the date and time of the earnings release, including whether it falls pre-market or after-hours. It also reviews the company's earnings call from the prior quarter for any guidance or commentary.